**My Claude project has a lot of uploaded files. Do I have to tell Claude which one to read, or does it figure that out?**

You don't have to. Claude can automatically find and use the most relevant parts of the documents in a project's knowledge base. Naming a document still helps, though: mentioning a specific one in your question helps Claude focus its search. For example, you could ask, "Based on our Q3 report, what were the top customer concerns?" That wording points Claude toward the Q3 report among everything else you've uploaded. When you already know which document holds the answer, include its name in the question you type in the project chat.